Six months into her first job, a junior developer was placed on a project to rebuild a sprawling old application she barely understood, and she doubted she could contribute to design talks. Anthropic's Code Modernization Playbook recommends treating AI as a thought partner in architectural discussions rather than only as a code generator. It says agentic coding tools like Claude Code show particular strength in teaching concepts, debugging complex issues and supporting long-form thinking about system design. According to the playbook, these tools walk developers through the reasoning behind architectural decisions, so teams learn why a change improves the system as well as what to change. It adds that they enable newer developers to architect systems and perform modernizations without expert-level understanding of the codebase.